**What the Development Partner Program's shared sessions are for**

The Development Partner Program, Anthropic's optional program for sharing Claude Code sessions, serves three purposes. The sessions that eligible organizations contribute help Anthropic enhance Claude's coding capabilities for all users. They let Anthropic improve its models based on actual developer workflows. They also help advance the field of AI-assisted coding. Each organization decides for itself whether to take part in the sharing.